**Q: We maintain SDKs in two languages and spend a lot of time on review. What have early users done with GitHub-triggered routines in Claude Code?**

Anthropic reported two patterns on April 14, 2026 for GitHub routines, which are Claude Code automations that start in response to GitHub repository events.

Library port fits the two-language case. Every pull request (PR) merged to a Python SDK triggers a routine that ports the change to the parallel Go SDK and opens a matching PR.

Bespoke code review targets the review load. When a PR is opened, the routine runs the team's own checklist across security and performance and leaves inline comments before a human reviewer looks.